**I'm an org admin, so my federation rule for flagged messages is covered on permissions, yes?** I also hoped to match several of our jobs with one broad rule.

Two corrections. Your own admin role isn't sufficient: the service account attached to the rule needs the admin role as well. And the rule should match one exact workload identity, so drop the broad match.

On Claude Platform, Workload Identity Federation is how a workload gets an access token for reading flagged messages through the Safety Cases API (beta). Create the federation rule in the Claude Console and give it the `flagged_messages:read` scope. The resulting token covers every workspace in the organization, and the SDK gets it from your federation settings.